# Threat walkthrough: how changes to Access Transparency records would surface

Anthropic's Access Transparency transparency log (beta) is tamper-evident: signed checkpoints commit to every entry through a Merkle tree hash. This walkthrough takes hypothetical changes and names what exposes each one when you use `axt-verify`, the open-source verifier. Exit status `1` denotes a verification failure.

**A recent event is edited on the Activity Feed.** `run` re-reads a window of events, 7 days by default, and compares them with what earlier runs recorded. Different leaf bytes for the same event produce exit `1`.

**A recent event is moved or loses its position.** A changed index, or an absent index where one existed before, fails the same comparison.

**An event is duplicated.** One activity `id` at two indices, or twice at a single index with differing content, fails when it occurs inside one run or one `events FILE` input.

**The proof is withheld.** For an event the feed served, an inclusion proof request refused with `400`, `401`, or `403` counts as a failure and not as a transient error.

**Another event's proof is substituted.** A response whose `leaf_index` is not the requested one also exits `1`.

**Old log history is rewritten.** Here your own records do the work. A checkpoint archived in storage you control, for example each day, fixes what the log said on that date. Months afterward, the log must still produce a consistency proof from that archived tree size to its current checkpoint, or verification fails. Such a record is the strongest evidence available to you.

For each of these exit `1` results, preserve the state file and output and report to your Anthropic account representative or Anthropic support.